**When Anthropic undoes an automatic spend limit raise in the Claude API, my understanding is that the member doesn't always get their old number back, and sometimes the limit just disappears. Correct?**

Correct. An automatic raise is an increase to a member's per-user limit that came from an automatically approved request, and Anthropic later reverts it unless the limit is first set to a different amount. In the Claude API's beta Spend Limits API, `BetaSpendLimitAutoRaiseRevertsTo` describes what that revert does, and it has two forms:

- `BetaSpendLimitAutoRaiseRevertsToAmount` restores the per-user amount that the member had earlier.
- `BetaSpendLimitAutoRaiseRevertsToInherited` removes this limit, so an inherited limit applies to the member again.